The Data retention page of Claude Console lives at platform.claude.com/settings/privacy. It contains Usage data and feedback, where an Admin of the Console account finds the switch that manages whether organization members can submit thumbs up / thumbs down feedback to Anthropic. The URL path ends in `settings/privacy`, even though the page itself is named Data retention.